**Will I need my own deserializer for Claude's replies in a Java project, or does the Anthropic SDK return typed objects?**

You get typed objects. Requests in the Anthropic Java SDK follow one pattern: build an instance of a `Params` class, pass it to the corresponding client method, and receive the response deserialized into an instance of a Java class. For Messages, the input is a `com.anthropic.models.messages.MessageCreateParams`, the method is `client.messages().create(...)`, and the return value is a `Message`.

```java
import com.anthropic.client.AnthropicClient;
import com.anthropic.client.okhttp.AnthropicOkHttpClient;
import com.anthropic.models.messages.Message;
import com.anthropic.models.messages.MessageCreateParams;
import com.anthropic.models.messages.Model;

AnthropicClient client = AnthropicOkHttpClient.builder()
    .fromEnv()
    .build();

MessageCreateParams params = MessageCreateParams.builder()
    .maxTokens(1024L)
    .addUserMessage("Hello, Claude")
    .model(Model.CLAUDE_OPUS_5_6)
    .build();

Message message = client.messages().create(params);
```